# Design note: who traces what in a Managed Agents application

An application built on Managed Agents does work in several places, and OpenTelemetry spans come from different sources depending on where the work happens. Two features are involved. SDK tracing means the Anthropic SDK emits spans in your own process. API tracing gives observability into the Claude API itself.

**Requests from our code.** When our service sends an event to a session, the SDK traces that request. The same holds for the other requests that our code sends.

**The agent's work in the session.** Model requests that the agent makes, tools that the API runs, and the session as a whole fall under API tracing. A design that needs visibility into those steps has to include it.

**Tools run by the session tool runner.** The Python, TypeScript, and Go SDKs trace every tool that their session tool runner executes. This coverage is stated for those three languages.

**Tools run in a self-hosted sandbox.** Here our sandbox runs the tools, so tool spans originate in the SDK instead of the API. The environment worker in the Python, TypeScript, and Go SDKs traces the tools that it runs and groups its spans under one `anthropic.environment.work` span per work item.

**Platform constraint.** SDK tracing for Managed Agents is available with all models on the Claude API, Claude Platform on AWS, and Claude Models on Google Cloud (Anthropic managed).